At a car-sharing company, a service that has Claude summarize vehicle damage reports is moving from one engineer's experiments to a team-run deployment. The team wants the credential to act as the service rather than as that engineer.

In the Claude Console, the **Linked account** setting of a Developer API key (the secret that lets code call Claude) determines who the key acts as. The **Create key** dialog gives three choices:

- Your name, marked **(you)**, creates a personal key.
- A service account creates a service account key. Only organization admins can pick one.
- **Not linked** creates a legacy workspace key, which shouldn't be used for new integrations.

The service account option fits this goal. Since the engineer isn't an organization admin, an admin has to create the key. **Not linked** is the wrong shortcut for a new integration like this one.